**Q: If I enable package managers, will my agent's web fetch tool suddenly be able to browse GitHub too?**

Not because of that setting. In a Claude Managed Agents (beta) cloud environment with `limited` networking, `allow_package_managers` adds no hosts for web search and web fetch. The same is true of `allow_mcp_servers`.

What `allow_package_managers` does widen is the reach of code in the sandbox, which gains the package manager hosts, including every repository and path on `github.com`, `gitlab.com`, and `bitbucket.org`. `allow_mcp_servers` opens no host to sandbox code at all, since Managed Agents connects to MCP servers from Anthropic's servers. Don't switch on either option as a way to give `web_search` or `web_fetch` more sites. Both are recommended to stay `false`, unless the environment's `packages` setting lists packages, which requires `allow_package_managers` to be `true`.